With the Mixpanel connector for Claude, users can carry out several kinds of work on their Mixpanel data inside Claude. Three types of analysis are named in its marketplace listing: segmentation, funnel and retention. Beyond those, users can explore their event taxonomy, manage Lexicon metadata, analyze session replays and resolve data quality issues.